**`.claude-button:focus-visible`**

`.claude-button:focus-visible` is the CSS rule that draws the focus outline on the Claude button, the sign-in or Linked billing button of Claude Platform OAuth (beta). The outline is 2 pixels wide, uses the button's text color, and sits 2 pixels out from the button. A 2-pixel ring in the button's fill color surrounds the button as well.

```css
.claude-button:focus-visible {
  outline: 2px solid var(--claude-button-text);
  outline-offset: 2px;
  box-shadow: 0 0 0 2px var(--claude-button-fill);
}
```